# Case Study: A Ticket Tagger and a Reply Drafter Share One Config File

A help desk tool built on the Anthropic Python SDK makes two kinds of Claude API call. Claude Haiku 5.5 tags incoming tickets, and Claude Opus 5.6 drafts replies. The team's shared config, carried over from an earlier project, added a fixed thinking allowance (`budget_tokens`) to every request, and both calls came back with a 400.

Each model had its own rule behind the rejection. Claude Haiku 5.5 supports adaptive thinking only, has it on by default, and refuses `budget_tokens`. Claude Opus 5.6, like Claude Sonnet 5.6 and Claude Opus 5.5, thinks on every request. These three models accept either no `thinking` argument or the equivalent `{"type": "adaptive"}`, and they answer a budget or `{"type": "disabled"}` with a 400 at any effort level.

The team deleted the budget. For the drafter it set depth through effort, which defaults to `medium` on Claude Opus 5.6. Effort belongs in `output_config`, not in `thinking`, and takes `low`, `medium`, `high`, `xhigh` or `max`.

```python
try:
    draft = client.messages.create(
        model="claude-opus-5-6",
        max_tokens=16000,
        output_config={"effort": "high"},
        messages=[{"role": "user", "content": ticket_text}],
    )
except anthropic.BadRequestError as e:
    print(f"Bad request: {e.message}")
except anthropic.NotFoundError:
    print("Invalid model or endpoint")
```

Because the config file also holds model names, the team kept these failures apart. An invalid model or endpoint raises `anthropic.NotFoundError`, while a bad request raises `anthropic.BadRequestError` with details in `e.message`. Key problems have two further classes: `anthropic.AuthenticationError` for an invalid API key and `anthropic.PermissionDeniedError` for a key that lacks the required permissions.